**Q: How does the research-start output warn students not to trust it as finished research?**

It opens with a banner. The output template of the research-start skill, in the legal-clinic plugin of Anthropic's claude-for-legal repository, begins with the heading "RESEARCH ROADMAP — LEADS, NOT AUTHORITIES". Beneath it, the banner says that "Nothing below is a verified citation" and that every statute, case area and search term is a starting point for the student's own research. The student verifies currency, applicability and accuracy, and finds the actual cases. The banner adds that something turning out wrong or outdated is expected, because "this is a map of where to look, not a substitute for looking."